**Q: The Bedrock setup wizard in Claude Code gave me a short "A request to AWS timed out" message once, and another time it just labeled a model `unreachable`. Related?**

They can come from the same kind of stall, reported differently on different steps. During credential verification, the wizard has an overall limit (60 seconds by default) that produces a `Timed out after 60s waiting for AWS` message. A single stalled request to AWS can also hit its own per-request timeout on that step, which shows the shorter line:

```text
A request to AWS timed out. Check your network and proxy settings, then try again.
```

On the model pin step, the same timeouts show neither message. The wizard marks the model as `unreachable` instead.